**The Teamtailor plugin for Claude: an overview**

Teamtailor is listed as a plugin in the Claude marketplace, where its description reads: "Chat with your recruitment data: jobs, candidates, pipelines, and todos from Teamtailor." The plugin works with a user's existing Teamtailor account, and it respects the permissions of that user.

Its capabilities fall into three areas. The first is asking questions about hiring work. A user can ask about their open jobs and see how candidates move through each stage of the recruitment pipeline. Claude can also give quick summaries of a candidate's profile, application and activity history.

The second area is acting on what those questions turn up. The plugin is not limited to reading, because it can move an application from one stage to another, add tags, set custom fields and manage todos. According to the listing, this lets a user leave the data ready for the next hiring decision.

Job postings make up the third area. Through the plugin, a posting can be updated with three kinds of material: screening questions, required skills and traits, and interview kits. The listing sums these up as "everything a recruiter needs to keep candidates moving toward an offer."